After years of protecting web forms from database attacks, a backend developer joins a team building a research agent. She assumes her old rule set can be copied over with minor edits and asks why colleagues doubt it.

Anthropic's guide "Zero Trust for AI agents" says that input sanitization, the screening of input before it is processed, does not translate directly from traditional technologies to agents. It draws the contrast with SQL injection, which has well-defined patterns and constrained input fields. Agent inputs are freeform and unpredictable, and that makes simple enforcement rules insufficient.

Her habits still have a place. The guide says teams can define expected schemas, enforce maximum lengths and reject known bad patterns before they reach the agent. Its Enterprise tier adds pattern matching for known threats and payload filtering, and its Advanced tier adds spotlighting, which clearly delimits untrusted content.